`stop_reason: "refusal"` on the final response of a Claude API request that used the beta `fallbacks` parameter means that the whole chain refused. The `fallbacks` parameter has the API re-run a declined request on a fallback model inside the same call, yet that model can also refuse. For a request to `claude-fable-5-2` with `fallbacks: [{ model: "claude-opus-4-8" }]`, a final refusal says the fallback did not rescue the request.